**Honestly, my team is nervous that agents mean job cuts. Are there finance companies using them to help staff instead, and doing what exactly?**

Anthropic's October 30, 2025 article "Building AI agents for financial services" named Block and Campfire as financial services organizations doing that. Its claim is that, when implemented thoughtfully, AI agents amplify what a workforce can accomplish rather than replace it. Three kinds of use were listed. Design teams turn ideas into working prototypes without coding barriers. Operations teams automate the closing of case tickets. Accounting teams query financial data through natural language, perform flux analyses and access audit support. Anthropic says this lets people focus on high-value work that requires their expertise.